Starting with web search and planning to add web fetch later, the author of a museum-loans research assistant wonders what handling code both can share.

Both are server tools on the Claude API, meaning that Anthropic executes them, and server-executed tools have five mechanics in common:

- The `server_tool_use` block records each call in the response, with an `id` prefixed `srvtoolu_`.
- `pause_turn` continuation resumes a long-running turn after the API pauses its server-side loop.
- Mixed turns occur when Claude calls a server tool together with a client tool, which the developer's code runs, and the API defers the server call until the client results return.
- Zero Data Retention (ZDR) eligibility is among the shared mechanics.
- Domain filtering is shared as well.

One layer that parses these blocks and handles the `pause_turn` and `tool_use` stop reasons can serve both tools.